**Decision Guide: Message, Email or Hand Off with Jetpost**

Jetpost is a Claude marketplace plugin that works as a shared inbox. When something written in Claude needs to reach another reader, the choice of route depends on who the reader is and what that reader will do next.

**The reader is a teammate, or the whole team.** Send a message. A note, update or summary can go to one teammate or to everyone on the team, and you stay in the chat while sending it. It arrives in each recipient's Jetpost inbox, and they are notified.

**The reader is not on Jetpost.** Use email. The plugin can share any note by email with anyone, including people who haven't joined Jetpost yet. The listing names clients, partners and new hires as readers who can open a note this way without an account.

**The recipient has to continue the task.** Hand it off. A task begun in Claude can be passed to a teammate or to another AI tool. The listing says that nothing gets lost, since every note carries the full context.

To judge whether a piece of work suits the plugin at all, compare it with the uses that the listing recommends. These are daily standups and status updates, meeting notes, project briefs, research write-ups, client updates, team announcements, and AI handoffs between Claude, ChatGPT and other assistants.